**Q: The flowchart Claude made runs top to bottom, and you can't tell which team owns which step. Can those two things be changed after the fact?**

Both can be changed with a follow-up request in the conversation. Claude can reorganize the flow direction of the diagram, for instance switching it to run left to right, and it can apply color coding that separates owners or stages. State the direction and assign the colors yourself:

```
Can you reorganize this to flow left-to-right instead of top-to-bottom? Also use colors to distinguish different team owners—sales in blue, customer success in green, implementation in orange.
```

The same approach works if you would like colors to mark stages of the process in place of teams.